An application that already knows what outcome it wants from a Claude Managed Agents agent has no need for a follow-up request after creating the session. The outcome travels with the create call, and because the list of seed events is then non-empty, the session begins in `running` with the agent loop started. To do this, pass one `user.define_outcome` event, complete with its `rubric`, in `initial_events`. One is the limit: a second outcome event causes a 400 and no session.